**Q: I dispatched a shell command in the background with Claude Code and its row has gone unresponsive. I assumed pressing Enter again in agent view would restart it like my other sessions. Why doesn't it?**

The second `Enter` restarts unresponsive background sessions whose saved conversation can resume. A row running a shell command is an exception. Claude Code never restarts such a row for you, since restarting would execute the command a second time.

To clear it, stop the row yourself, either by pressing `Ctrl+X` on it in agent view or from the shell:

```bash
claude stop <id>
```

If you do want the command to run again, dispatch it again.